**Lots of our people have Google email aliases. Does that matter if Claude uses both SAML sign-in and SCIM?**

Yes, and it's a critical point of the setup. When Claude is connected to Google Workspace through both SAML (for single sign-on) and SCIM (for automated provisioning), the two must both use `primaryEmail`. For anyone with aliases, make sure their primary Google email matches what SCIM sends.

In practice, the SAML app's `email` attribute and Name ID come from Primary email, and the autoprovisioning settings map `primaryEmail` to the Claude email field. This concerns Enterprise plans and eligible Console organizations, the only ones where SCIM is available.